A researcher who wants Claude to produce and examine gene expression data from a plain-language request can turn to a plugin in the Claude marketplace built for that job. The data originates from a "virtual human," and a prompt written in natural language is what starts the process. This plugin is called Synthesize Bio, and it covers both generating the expression data and analyzing it.